Suppose one engineer is upgrading a service from an earlier Claude version to Claude Mythos 5.2 while a colleague upgrades another service to Claude Fable 5.2. Both will open the same document on Claude Platform. Anthropic's list of migration guides, which explain how to move to the latest Claude models, has no standalone entry for either of the two. What both engineers need is the combined Claude Fable 5.2 and Claude Mythos 5.2 migration guide.